**We signed a Claude Enterprise contract last week and I'm new to all this. Do I have to buy a special seat so our engineers get Claude Code?**

No separate seat is needed. Newly signed Enterprise contracts use one seat type, the single Enterprise seat, and it includes Claude Code, Cowork, Chat and more. The older Chat, Chat + Claude Code, Standard and Premium seats are legacy types that new contracts don't offer. Keep in mind that the seat fee pays for access only and includes no usage: the tokens your engineers consume are billed separately at API rates.